For eight months, Chloe has led the upkeep of a developer tool in the Model Context Protocol (MCP) project and now wants the right to merge changes there. Remembering how she first joined, she starts looking for two backers from different companies and expects a week of silence to count as approval.

That was the process for becoming a Member. The MCP Contributor Ladder handles the Maintainer role, the steward of a named area with merge rights in it, differently. A Maintainer candidate is sponsored by one Maintainer or Core Maintainer, and the approval comes from Core Maintainers, who provide project-wide technical leadership.

Chloe therefore needs a single sponsor holding one of those two roles, followed by Core Maintainer approval. Her six-month minimum as a Member is met, but advancement remains discretionary.